A grandmother who speaks little English is handed forms by a child welfare agency, and her caseworker doesn't read her language. For agencies using Binti, a technology platform for child welfare, the answer is Binti Translate, a feature powered by Claude.

With Binti Translate, she completes the forms in her preferred language. Her responses are then translated automatically for the caseworker. Anthropic's case study on Binti gives two benefits for this arrangement. It reduces interpretation costs, and it ensures that non-English-speaking families can fully participate in the process. The feature is one of three core Claude-powered features in Binti, which the company introduced partly so that social workers are able to support all families. The other two handle form and case note drafting and natural-language questions about case information.